**Q: Oops. We requested `offline_access` for Claude Linked billing, but our handler discarded the refresh token. Where do I fetch it again?**

You can't fetch it. In Claude Platform's Linked billing (beta), the code exchange hands over the OAuth tokens a single time. Getting a refresh token again requires unlinking the customer and having them link once more.

Requests you send as your operator service account don't use the customer's OAuth tokens, so that way of billing works without them. The tokens are required if you want a separate credential for each customer, which is why you should store them even when you bill as your service account today. Change the handler so that it saves `access_token` and `refresh_token` as secrets as soon as the exchange responds.